`Artifact version not found` is the 404 message from either artifact endpoint of the Claude Compliance API. Generated files have more variants, depending on the endpoint, the ID's form and what is missing:

- The metadata endpoint returns `Generated file not found`.
- The content endpoint returns `Generated file content not found` or `File content not found`.
- Either generated-file endpoint can return `File not found` or `Chat conversation not found`.

Every one of these is resolved by looking up the originating chat with Get chat messages.